When a trial's trimmed registry address fails with an error, the fallback is the complete record at `https://clinicaltrials.gov/api/v2/studies/<NCT>?format=json`, and the switch is reported in the step's problem field. The normal routes are a connector's get-trial-details tool for the NCT id, or a `web_fetch` of the API v2 record cut down to the needed fields. That trimmed address is the `record_url` in the batch file of the Clinical Trial Forecast skill (anthropics/life-sciences). All of this applies only with an outside registry route; without one, attached records are used.